`"expired"` is one of four result types that the Claude API's Message Batches API reports for a request in a batch, alongside `"succeeded"`, `"errored"` and `"canceled"`. A request with this result type needs to be resubmitted. In the Anthropic Python SDK, the value appears at `result.result.type`, where `result` is an item from `client.messages.batches.results(...)`.

```python
if result.result.type == "expired":
    print(f"[{result.custom_id}] Expired - resubmit")
```